A developer building a reading-list assistant lets Claude open web pages, but she wants a say in where the links it opens come from. Her current workaround is a long paragraph of prompt instructions.

The web fetch tool in the Claude Messages API (`POST /v1/messages`) has a setting for this. Its optional `url_sources` object decides which sources feed the set of URLs the tool may fetch. It has three optional fields: `client_tool_results` for results of client tools, `server_tool_results` for results of server tools, and `user_input` for URLs in user messages. Her assistant should open only links that readers paste, so she declares this entry in `tools`:

```json
{
  "type": "web_fetch_20260318",
  "name": "web_fetch",
  "url_sources": {
    "client_tool_results": {"type": "none"},
    "server_tool_results": {"type": "none"},
    "user_input": {"type": "all"}
  }
}
```

If she leaves `url_sources` out altogether, every source contributes fetchable URLs.